A developer at a mid-sized manufacturer has been asked to write down the company's look-and-feel rules so they can be packaged for Claude, and she does not know which topics such a document should cover. Anthropic's claude-cookbooks GitHub repository has a model to study. In `skills/custom_skills/applying-brand-guidelines` there is a custom skill, meaning a package of instructions, code and resources that gives Claude a specialized capability, and it includes a `REFERENCE.md` file. That file is a sample brand guidelines reference for Acme Corporation, a made-up company. Its headings give her an outline: a quick reference card, color codes, document templates, accessibility standards, file naming conventions, common mistakes, department-specific guidelines, international date and currency formats, a version history and contact details for questions. She can keep that structure and replace Acme's values with her own company's.